One `client.messages.create()` call can supply a header value and the message content at the same time in the Anthropic TypeScript SDK. Destructure the result into `data` and `response`, renamed here to `message` and `raw`, and read from each. Expect something different for `stream: true` and for file downloads: no body is read up front, so `data` arrives as the unread stream or `Response`. The method behind this shape is `.withResponse()`.

```typescript
const { data: message, response: raw } = await client.messages
  .create({
    max_tokens: 1024,
    messages: [{ role: "user", content: "Hello, Claude" }],
    model: "claude-opus-5-6"
  })
  .withResponse();
console.log(message.content, raw.headers.get("X-My-Header"));
```